**Q: If I give Adspirer Social Ads access to my ad accounts, a new campaign won't start running the moment it's created, right?**

That's right. New campaigns created by Adspirer Social Ads, the Meta and TikTok advertising agent in the Claude marketplace, start in a paused state. Its listing says this means nothing goes live without the user, who sets the strategy and approves the moves. The agent's access is broad all the same: it has full campaign read and write access, so it can both look at campaigns and change them. It plans social advertising campaigns, launches them paused, and runs them autonomously.